The Vybit Notifications plugin for Claude covers more than creating vybits (the Vybit platform's notification endpoints) and triggering push notifications. Its marketplace listing names four further capabilities. Claude can browse public vybits and subscribe to them, it can manage access permissions, it can view notification logs, and it can monitor API usage.